A restaurant franchisor and its largest franchisee each run their own Claude Enterprise organization. The franchisee sends over a few claude.ai project IDs and asks head office's developer to apply the same region codes used at headquarters. Every one of those requests fails with `404`, although the franchisee's staff have the projects open on screen.

This is the documented behavior of the Admin API project tag endpoints, which are in beta for eligible Claude Enterprise organizations. A project tag is a label that an organization puts on a claude.ai project for cost reporting, and a request that names another organization's project returns a `404` error. That covers reads as well as changes.

Head office can tag only its own projects. To label the franchisee's projects through the API, the requests have to come from the franchisee's organization, which must itself be eligible.